A data engineer whose company builds on Google Cloud is wiring a live log of what an agent session does. He tried swapping only the hostname in a Claude API URL and suspects pieces of the address are missing.

They are. On Google Cloud (Anthropic managed), the Stream Events endpoint of Claude Managed Agents (beta) delivers a session's events as server-sent events from a longer URL:

```
https://claude.googleapis.com/v1/projects/$ANTHROPIC_GOOGLE_CLOUD_PROJECT/locations/global/workspaces/$ANTHROPIC_GOOGLE_CLOUD_WORKSPACE_ID/invoke/v1/sessions/$SESSION_ID/events/stream
```

Read left to right, the path names his project, the `global` location and his workspace id. Next comes `/invoke`, followed by the API path `/v1/sessions/$SESSION_ID/events/stream`, the same path that the Claude API uses. The segment `v1` therefore appears twice. He sets the project, workspace and session variables and sends a GET request, which the example authenticates with a Google Cloud access token.